**Getting "ANTHROPIC_API_KEY is not set" from the Rust MCP client. Where's that from?**

It comes from `request_model`, the helper that sends requests to Claude in the Rust client from the Model Context Protocol (MCP) "Build an MCP client" tutorial (docs version 2026-07-28). The helper reads the `ANTHROPIC_API_KEY` environment variable on each call and fails with that message if the variable is missing:

```rust
let api_key = std::env::var("ANTHROPIC_API_KEY").context("ANTHROPIC_API_KEY is not set")?;
```

Make sure the variable is present in the client process's environment and holds your Anthropic API key. With the key found, the helper posts the request to `{base_url}/v1/messages`, sending the key in the `x-api-key` header. `base_url` is the API base URL, taken from `ANTHROPIC_BASE_URL` if set and from the `ANTHROPIC_API_BASE` constant otherwise.